In a video-editing app, a Claude API assistant can trim clips, add captions, grade color, mix audio and export in many formats, each through its own tool. The developer wants those schemas available without placing them all in front of Claude at the start of every session.

Tool search does this with two changes to the request. First, each tool definition that should wait gets this setting:

```
defer_loading: true
```

Second, the developer adds a tool search tool, which is what lets Claude look up the others. Both steps belong to the setup.

Deferred definitions remain outside the context window until Claude asks for them. When an editor requests captions, Claude can discover the captioning tool on demand, and the audio and export schemas stay unloaded. The lookup takes one extra turn.